**We process scanned receipts with short text prompts. I figured only text-heavy apps see token counts move on Claude Haiku 5.5. Right?**

Not quite, because images are affected as well. Large images count as more visual tokens on Claude Haiku 5.5, which raises cost. A 2,000 by 1,500 pixel image costs about 2.5 times as many visual tokens as on Claude Haiku 4.5. Your text prompts grow too: the same text produces approximately 30 percent more tokens on Claude Haiku 5.5 than on Claude Haiku 4.5, with the exact increase depending on content.

Count your prompts again with `model` set to `claude-haiku-5-5`, then revisit `max_tokens` limits and cost estimates. Include the fact that Claude Haiku 5.5 requests omitting `thinking` run with adaptive thinking.